A release engineer is writing internal notes on how a container add-on gets from source code to a published version. His example is Anthropic's GitHub repository anthropics/devcontainer-features, home of a Dev Container Feature that installs the Claude Code CLI, and he wants to record the release step as that project documents it.

The README of anthropics/devcontainer-features gives this command for publishing, run with the dev container CLI (github.com/devcontainers/cli):

```bash
# Publish the feature
devcontainer feature publish -n anthropics/devcontainer-features .
```

The value after `-n` is `anthropics/devcontainer-features`, and a dot closes the line. When copying it, he notes that the README writes the singular `feature` in the publish command, while its test command, `devcontainer features test -f claude-code .`, uses the plural `features`.